**Do I need a second tunnel for my authorization server, or can the Claude Platform MCP tunnel I already have carry it too?**

The existing tunnel can carry it. Add another entry to the proxy's `routes` map, next to the one for your MCP server:

```yaml
routes:
  mcp: http://your-mcp-server:8080
  auth: http://your-auth-server:8080
```

Restart the proxy after the edit, with `docker compose restart mcp-proxy` on Compose or `helm upgrade` on Helm. This route is the first step in sending backend OAuth calls through the tunnel; the discovery metadata of the authorization server and of the MCP server then has to reference `https://auth.<tunnel-domain>`. MCP tunnels on Claude Platform are in research preview.